Inside `analyze_multiome`, the pipeline function of the scvi-tools skill's MultiVI reference (bio-research plugin), the preprocessed RNA and ATAC objects are combined into one MuData object under the keys `"rna"` and `"atac"`. That object is registered with `setup_mudata`, using the `"counts"` layer for both modalities, and a MULTIVI model is then trained with early stopping turned on.

```python
mdata = md.MuData({"rna": adata_rna, "atac": adata_atac})

scvi.model.MULTIVI.setup_mudata(
    mdata,
    rna_layer="counts",
    atac_layer="counts",
    batch_key=batch_key,
    modalities={"rna_layer": "rna", "batch_key": "rna", "atac_layer": "atac"}
)

model = scvi.model.MULTIVI(mdata, n_latent=n_latent)
model.train(max_epochs=max_epochs, early_stopping=True)
```